# Worked example: checking model support for threshold compaction, platform by platform

A developer has four candidate models and four possible platforms. Each deployment will use threshold compaction through the Messages API, the beta feature that summarizes older context when input tokens reach a trigger. Support is listed per platform, so each model needs its own check.

**Claude Mythos 5.** Amazon Bedrock lists it, and so does Claude Models on Google Cloud (Anthropic managed). Amazon Bedrock (bedrock-runtime) carries only Mythos 5.2 and 5.1, and Claude Platform on AWS lists no Mythos model at all.

**Claude Mythos Preview.** None of the four platforms lists it.

**Claude Opus 4.6.** Three of the four list it. Amazon Bedrock is the exception, with Opus 5.5, 5, 4.8 and 4.7 only.

**Claude Haiku 5.5.** All four list it.

The checks follow from these lists:

- **Amazon Bedrock** (Messages API only): Haiku 5.5; Sonnet 5.5 and 5; Opus 5.5, 5, 4.8 and 4.7; Mythos 5.1 and 5; Fable 5.1 and 5.
- **Amazon Bedrock (bedrock-runtime)** (Messages API only): Haiku 5.5; Sonnet 5.6, 5.5, 5 and 4.6; Opus 5.6, 5.5, 5, 4.8, 4.7 and 4.6; Mythos 5.2 and 5.1; Fable 5.2, 5.1 and 5.
- **Claude Platform on AWS** (Messages API and Managed Agents): the same Haiku, Sonnet, Opus and Fable versions as bedrock-runtime, without Mythos.
- **Claude Models on Google Cloud (Anthropic managed)** (Messages API and Managed Agents): those same Haiku, Sonnet, Opus and Fable versions, plus Mythos 5.2, 5.1 and 5.

Of the four candidates, Claude Haiku 5.5 is the only one that the developer can deploy with compaction on all four platforms.